**Q: I dropped a Python script into `.claude/hooks/` and assumed the Claude Agent SDK would run it automatically. Nothing happens. Isn't the folder enough?**

The script is only half of the setup. Hooks are scripts that run automatically on events such as tool calls, and the Claude Cookbook chief of staff setup splits them into two pieces:

- The script in `.claude/hooks/` defines *what* behavior is executed when the hook is triggered.
- The configuration in `.claude/settings.local.json` defines *when* the hook is triggered.

For example, `report-tracker.py` holds the logging behavior, and the configuration attaches it to the `PostToolUse` event for the Write and Edit tools, so it runs after those tools complete. The configuration file also has to load, so pass `setting_sources=["project", "local"]` in `ClaudeAgentOptions`.